**betaZodTool() in the Claude TypeScript SDK**

`betaZodTool()` is the recommended helper for defining tools for the tool runner, the beta SDK feature that handles the tool use loop. It describes a tool's inputs with a short schema in Zod, a TypeScript library for declaring and validating the shape of data, so no JSON schema is handwritten. The same Zod schema validates the input that Claude sends. Zod 3.25.0 or later is required. Here `getWeather` is the developer's own lookup function:

```typescript
import { betaZodTool } from "@anthropic-ai/sdk/helpers/beta/zod";
import { z } from "zod";

const weatherTool = betaZodTool({
  name: "get_weather",
  description: "Get today's current weather for a city.",
  inputSchema: z.object({
    city: z.string().describe("The city to check"),
  }),
  run: async ({ city }) => getWeather(city),
});
```